**`update_scheduled_task` (Claude Code Desktop)**

`update_scheduled_task` is an MCP (Model Context Protocol) tool that lets a scheduled task in Claude Code Desktop change its own schedule or its own prompt. The change needs your involvement: click **Run now**, which starts the task immediately from its detail page, and approve the tool call. That approval is required each time.